Claude Desktop, Claude Code and other MCP hosts connect to an MCP server directly from the user's machine, so each of their users has a distinct IP address. According to the abuse-protection reference of the `build-mcp-app` skill in Anthropic's `mcp-server-dev` plugin, per-IP rate limiting therefore works for these direct-connect clients. claude.ai is different: its traffic comes through Anthropic's egress IPs, and a server can only limit that aggregate Anthropic pool.